**Two ways to drive tool use with a Claude SDK**

Someone connecting functions to Claude has a choice about who runs the cycle of request, execution and returned result. One route is to code that loop personally, calling the API repeatedly until Claude has what it needs. The other is to let the SDK handle the whole loop, which cuts the work down to describing the tools, sending the prompt and waiting for the result. That second route is the tool runner, a beta feature offered for Python, TypeScript, Go, Java, Ruby, PHP and C#.